**Where Claude Code lands after a PowerShell command**

If a foreground command in the preview PowerShell tool, run in Claude Code's main session, ends in a location outside the working directories, Claude Code goes back to the project directory. That is the default behavior. Some users want the return to happen after every command rather than only in that case, and they get it by setting `CLAUDE_BASH_MAINTAIN_PROJECT_WORKING_DIR` to `1`.